Samir, a warehouse supervisor, has been signed in to Claude for weeks. When he tries to update the phone number that receives his sign-in codes, Claude answers, "For your security, sign in again to change this setting."

Two-step verification by text message can be set up, changed, or turned off only shortly after signing in. The way forward is to log out, sign in again, and head directly to Settings > Account at claude.ai.

Before doing that, Samir needs to check one thing. Because two-step verification is already on for his account, getting back in takes a six-digit code texted to the number on file. If he can't receive texts at that number, he should not log out and should not click "Sign in again." Support can't sign him in without a code.